**`thread_fingerprint_mismatch`**

`thread_fingerprint_mismatch` is the failure that you get when the Claude SDKs' client-side refusal fallback middleware (beta) retries a request that continues a message thread. A message thread keeps one model. The retry changes `model` while keeping `thread`, so the two conflict. To avoid it, send requests without `thread`. The tool runner uses a thread by default, which means that you also need to turn off the thread there.